An IT lead wants staff to stop picking one family of models in the desktop app for a quarter, but she would rather not rewrite the list of models that her organization offers.

The setting for this is `deniedModels`, added in Claude Desktop v20.10192.0 (2026-12-29) for third-party (3P) deployments. It turned off single Claude models or a whole family, such as `opus`, in Claude Desktop, even if the organization's model list had them. All other models stayed available. She can name `opus` in `deniedModels` and leave her model list as it is. The reach was limited to Claude Desktop: the setting did not cover the Microsoft 365 add-in or Claude Code in a terminal, so it won't stop people from using that family there.